**Persisting information across the Linear bridge's sessions**

If information should carry over from one Managed Agents session to the next in the Linear × Claude Managed Agents quickstart, the session has to be given a store when it is created. The `sessions.create` call takes this entry:

```
resources: [{type: "memory_store", ...}]
```

The ID for that entry comes from `claude-lock.json`, and it appears there after a `memory_stores/<name>.yaml` file has been added and applied. The quickstart's CLAUDE.md names this cross-session option the Memory store extension.